Eight minutes into a background test run, a parking-meter vendor's Python agent hits a brief API overload, gives up, and exits while the tests are still going. The client was created with default settings, and the Claude SDK's default is 2 retries for a failed request. Anthropic's async tool loop example, a hand-written Messages API loop that runs slow tools in the background, raises the limit when it creates the client:

```python
import anthropic

client = anthropic.Anthropic(max_retries=10)
```

With `max_retries=10`, the client retries a failed request up to 10 times, so a short overload doesn't end the loop while a tool call is running. The setting covers short overloads. A loop can still stop after an error, and the example's final part then ends the calls that are still running.